If a credential can be found by grepping a lockfile, rotating it adds little cost for an attacker who has AI assistance. That is why a team authenticating its AI agents with rotated API keys is told to count the setup as a known gap, one that falls short of even the entry-level Foundation tier. The recommended order of repair is short-lived tokens first, with credentials bound to hardware wherever possible. The advice comes from Anthropic's guide "Zero Trust for AI agents".